In a `github_repository` resource for Claude Managed Agents (beta), `type` must be the string `"github_repository"` and `url` must follow `https://github.com/<owner>/<repo>`. Both are required. C# spells them `Type` and `Url`; Go spells them `Type` and `URL`. A `.git` suffix is not allowed, and any other form, SSH URLs among them, is rejected with an `invalid_request_error`. The smallest valid entry in Python looks like this:

```python
{"type": "github_repository", "url": "https://github.com/org/repo"}
```